The residuals and influence toggles are two controls on the interactive scatter that Claude builds in Claude Academy's linear regression example on Claude.ai. A residual is how far a point is off the fitted line, while influence is how much the fit depends on that point. Dragging points with the toggles on shows the difference between them. Placing an outlier and watching the line pull toward it also makes the squared-distance weighting click, since the learner sees big misses counting more.